Owning only a Standard vault leaves one option for Claude's customer-managed encryption keys (CMEK) on Azure Key Vault: a software-protected RSA key of at least 3072 bits, type `RSA`. A Premium vault accepts that type as well and adds two hardware-protected ones. The first is RSA of at least 3072 bits, type `RSA-HSM`. The second, which Anthropic strongly recommends whenever a key is new, is 256-bit AES, type `oct-HSM`.